**Claude's strong languages besides English**

Claude, from Anthropic, is best at English, but it is also especially good at some other languages. Portuguese, French, and German are among them. These three belong to the more than a dozen languages that Claude knows, and its translation between those languages succeeds to varying degrees.